**Defaults and overrides in the MCP tunnel Helm chart**

Some behavior of Anthropic's Helm chart for MCP tunnels (a Claude Platform research preview) is on by default, some is opt-in, and a little is fixed. Knowing which is which keeps ineffective lines out of `values.yaml`.

**Fixed.** Fields under `gateway.config.*` are handed to the proxy's configuration file; `upstream.allowed_ips`, `upstream.tls` and `log_level` are typical ones to adjust. Three fields are exceptions. The chart writes `listen_addr`, `tls.cert_file` and `tls.key_file` on every install, and values you supply for them in `gateway.config` change nothing.

**On by default.** Traffic into the proxy pod is blocked, because `networkPolicy.ingress.enabled` is `true`. With programmatic access, the setup component (the Job that authenticates through Workload Identity Federation) receives a projected Kubernetes ServiceAccount token. That mode also deploys a CronJob whose name is the Helm `fullname` plus `-cert-renew`. It runs `setup renew-cert` once a day on `serverCert.cronSchedule` (`0 0 * * *` UTC unless changed) and does nothing until the certificate comes within `serverCert.renewBefore` of expiring, 30 days by default. Watching expiry and confirming that renewal completed stay your job.

**Opt-in.** Outbound restriction starts when you set `networkPolicy.egress.enabled: true`. You then list your upstream MCP servers in `networkPolicy.egress.mcpServers`, by pod label selector or CIDR range, while `networkPolicy.egress.cloudflaredEgressCIDRs` separately allows cloudflared's path to the tunnel edge. A different OIDC token, say from SPIFFE, Vault or a cloud-SDK sidecar, is also opt-in: mount it through `setup.extraVolumes` and `setup.extraVolumeMounts`, then put the mount path in `api.wif.tokenFile`. The chart copies that path into `ANTHROPIC_IDENTITY_TOKEN_FILE`, which is where the setup component reads the token.